The developer of a theater box-office helper on Claude Sonnet 5 turned on reuse of repeated prompt text and watched spending rise. The very first line of the instructions reports seats remaining, updated on every call.

That line is the likely culprit. Prompt caching on the Claude API matches a prompt from its start, so a changing first line leaves no cached prefix to read.

In Anthropic's August 18, 2026 triage runs on Claude Sonnet 5 with the 5-minute cache, a 25-token status line at the front of the system prompt meant nothing was read from the cache, and the job cost more than with caching off. A later re-run with the same configuration gave $4.28 USD per run, close to the original $4.24 USD. Moving the line to the end of the newest user turn, after the last cache breakpoint, cost $0.59 USD per run.